**Q: Our screen-control agent runs on Amazon Bedrock with Claude Sonnet 5.5. I changed the model to Claude Opus 5.6 and now every call fails with a 400. We declare `computer_20251124`. What happened?**

That tool version is the cause. On Amazon Bedrock, Claude Opus 5.5 and Claude Sonnet 5.5 accept the `computer_20251124` computer use tool, but Claude Opus 5.6 rejects it with a 400 error. Its replacement is the `computer_toolset_20260801` toolset. The move has three parts: declare the toolset, stop sending the beta header that went with the earlier version, and update your agent loop.

The tool entry in Python has no name or display size:

```python
tools=[{"type": "computer_toolset_20260801"}]
```

In the loop, process every `tool_use` block in a turn, take the action from the block's `name` instead of `input.action`, and echo its `toolset_name` on the matching result.